Moving enterprises in regulated industries from AI pilots into production is the stated focus of one Preferred firm on the Claude marketplace's Service partners page. For healthcare, BFSI (banking, financial services and insurance) and similar regulated fields, it says it builds cloud-native platforms, enterprise AI and governed agentic systems with compliance built in. This self-described co-build AI studio is Aivar Innovations Private Limited.